**Q: Is 128K output tokens a hard ceiling on Claude Haiku 5.5? I have offline extraction jobs whose results could run longer.**

The 128K figure is the limit on the synchronous Messages API. On the Message Batches API, Claude Haiku 5.5 (`claude-haiku-5-5`) supports up to 300k output tokens when the request includes this beta header:

```
output-300k-2026-03-24
```

Both conditions have to hold: the request goes through the Message Batches API, and it carries the header. The 300k limit is a beta capability. Batching also lowers the cost of your offline extraction jobs, as Batch API requests get a 50% discount on input and output.